Tomasz runs a small print shop. He has ten minutes to review last month and wants to tell at a glance which problems are serious and which are paperwork.

The HTML close page from the month-end-prep skill, part of Anthropic's Small Business plugin, is laid out in distinct parts. Revenue, gross margin percent and net income are stat tiles, each with its month-over-month change as a context line. Reconciliation results appear in a table with tabular-nums amounts. The profit and loss narrative and the open-items checklist each get a panel.

Every flag carries a status pill, a small label with one of three levels:

- Good marks reconciled items.
- Warn marks missing receipts and uncategorized items.
- Critical marks unresolved settlement gaps and duplicates.

A missing paper-stock receipt shows as warn, while an unresolved gap in a payment processor's settlement shows as critical.